Handed a Claude Managed Agents session that another service started, your client cannot assume the agent waits for tool results. It may have been created to continue while calls run, and that alters how calls have to be answered. The session response settles the matter through its `async_tools` field. Take care if the session lives on a self-hosted Claude Managed Agents server, where the field is absent and an attempt to read it from the Java, C# or PHP SDK raises an error.